"Premium" customers of a greeting-card verse writer get the top effort level, while a global setting keeps Claude's reasoning switched off for everyone. On Claude Opus 5 the standard tier works, and each premium request from the Java service comes back as a 400.

The two settings conflict. On Claude Opus 5, the Claude API accepts `ThinkingConfigDisabled`, the Java SDK type that turns thinking off, only when effort is `HIGH` or lower, which means `LOW`, `MEDIUM` or `HIGH`. Combined with `XHIGH` or `MAX`, it returns a 400.

One fix keeps thinking disabled and caps the premium tier at `HIGH`. The other keeps the top effort and lets Claude think, either by omitting `.thinking(...)`, which runs adaptive thinking on Opus 5, or by saying so:

```java
.thinking(ThinkingConfigAdaptive.builder().build())
.outputConfig(OutputConfig.builder()
    .effort(OutputConfig.Effort.MAX)
    .build())
```

Claude Opus 5.5 and Opus 5.6 reject `ThinkingConfigDisabled` at every effort level.